# Lecture notes: what, where, doing, saying

A compact way to remember the structure of Claude Managed Agents (beta) is to attach one word to each of its four concepts.

**What: the agent.** The agent is a definition with five parts: the model, the system prompt, the tools, the MCP servers and the skills. The place of execution is configured separately.

**Where: the environment.** This is the configuration for where sessions run. It offers two options, an Anthropic-managed cloud sandbox or a self-hosted sandbox on your own infrastructure. A decision about hosting therefore belongs to the environment, and a decision about the system prompt belongs to the agent.

**Doing: the session.** A session is an instance of the agent running inside an environment. It carries out a specific task and produces outputs, which makes it the point at which "what" meets "where".

**Saying: events.** Your application and the agent exchange messages called events. A user turn is an event, the result of a tool is an event, and a status update is an event too.

The same order gives the procedure for a first autonomous agent:

1. Create an agent.
2. Set up an environment.
3. Start a session.
4. Stream the agent's responses.

Developers who work in Claude Code can hand over the agent setup by entering this command:

```text
/claude-api managed-agents-onboard
```

*Exercise.* A colleague wants the work to execute on company servers, with the same model and tools as before. Which concept is involved? The environment, because that is where a self-hosted sandbox is selected.